The maintainer of an open-source library, Jonas, switched on a Claude Code plugin for his whole repository and committed the change. A contributor cloned the project, started Claude Code, and reported that the plugin's skill wasn't there. Jonas suspects a bad commit.

The commit may be fine. Jonas used project scope, the install scope that enables a plugin for everyone who works in a repository. It does so through a committed file:

```
.claude/settings.json
```

Enabling is only part of the job. Each collaborator still installs the plugin on their own machine, where `~/.claude/plugins/` holds what Claude Code has fetched and installed. The plugin then loads at session startup or on a reload. Jonas should add a line to his contributor guide telling people to install the plugin themselves after cloning.